Self-hosted Claude Managed Agents ships a mock sign-in provider, a stand-in for the single sign-on that the server's console requires. Anyone who reaches this provider is given an administrator's token. On Docker Desktop, the sandbox containers where agent tools run are among those that can reach it. Under some Docker Engine releases before 28.3.3, machines on your network can reach it as well. Run the provider only with data you can afford to throw away.